**What does the end of a paused stream look like on the wire?**

*Writing test fixtures for Claude's Resumable Messages beta. I'd planned to put the token in `message_stop`, since that's the last event.*

Put it one event earlier, in `message_delta`. A stream that pauses inside a block can close with three events: `content_block_stop` marked `"incomplete": true`, then `message_delta`, then `message_stop`, which carries only its type. This example pauses at `max_tokens`:

```sse
event: content_block_stop
data: {"type": "content_block_stop", "index": 1, "incomplete": true}

event: message_delta
data: {"type": "message_delta", "delta": {"stop_reason": "max_tokens", "stop_sequence": null, "stop_details": {"type": "max_tokens", "resumption": {"type": "available", "token": "Er0BCkYIBxgC..."}}}, "usage": {"output_tokens": 32768}}

event: message_stop
data: {"type": "message_stop"}
```

The path to the token inside the `message_delta` event is `delta.stop_details.resumption.token`, and your tests should assert that the resumption type is `available` before reading it.